An @Claude identity profile is a reusable policy bundle that can hold five kinds of content, according to the `config-guide` skill of the `claude-tag-troubleshoot` plugin. Network rules are ordered allow/deny entries for outbound traffic. Credentials are secrets, such as API keys and OAuth tokens, made available to the session's tools. GitHub repository permissions give read, and optionally write, access to specific repositories. Plugins load in every session that the profile applies to. The instructions addendum is optional free text appended to the system prompt.